Before adding a risk-calculation plugin to Claude for his colleagues, an operations lead at a consulting firm has two questions. What components come in the package, and where do the calculations actually run?

For Pyvar Operational Risk, the Claude marketplace listing answers both under "What's included". The plugin contains one item, a skill named `pyvar-operational-risk`. According to the listing, that skill runs pyvar's 44 operational-risk functions on the live pyvar.com API, so the functions are carried out by calling pyvar's service. The figure of 44 in the skill's description is the same number of functions given in the plugin's headline.

He can therefore tell his colleagues that the package holds a single skill and that it works through the pyvar.com API. The listing, with its "Add to Claude" link, is at claude.com/marketplace/plugins/pyvar-operational-risk.